**Which image formats can I send to Claude, and must I encode them?**

*My users upload a mix of PNG screenshots and WebP photos. I had the impression that the Claude API wants base64 JPEG and nothing else.*

It's broader than that. Claude reads both text and images in Messages API requests, and four media types are supported: `image/jpeg`, `image/png`, `image/gif`, and `image/webp`. Your PNG and WebP files are both on the list.

Encoding is one of two options. An `image` block has a `source`, and the source's `type` can be `base64`, where you include the encoded data and its `media_type`, or `url`, where you point to the image's address. Either kind of block goes in the `content` array of a `user` message, next to a `text` block holding your question.